Hana manages a scheduling product for yoga studios, and she asks her engineer two things: must instructors approve the Zoom connection again every hour, and if not, how long can they go without doing so?

The answer lies in the refresh token. The oauth skill of the partner-built Zoom plugin in Anthropic's knowledge-work-plugins repository says that a Zoom OAuth refresh token obtains new access tokens without the user re-authorizing. Access tokens, the credentials that authenticate API requests, last 1 hour, so the refresh token is what spares instructors the hourly approval.

Her second question has no fixed answer. According to the skill, a refresh token's lifetime varies by flow, account and app configuration. About 90 days is common for some user-based flows, but the skill says to treat this as changeable behavior. Hana therefore cannot promise studios exactly 90 days.